If the color scheme of a first draft feels generic, a more artistic version comes from naming exactly what should change and asking for more than the default treatment. One example request says: "Choose something unique and aesthetically beautiful—design this like you're a creative director at a top branding agency." It goes on to ask for less white space while the text stays readable. Sent to Claude as a follow-up in the same conversation, instructions like these elevate the itinerary's design.